The research platform (for example Capital Group) is number 9 in the list of data sources in the `/pre-meeting` skill of Claude for Financial Advisors. It holds an asset manager's published research, which is read for a topic and never for the household. Only the `claude-for-financial-advisors:research-read` subagent reads it, never the main agent and never a `source-extract`. The subagent writes each topic's findings, citations and links, and the main agent places what it returns. This read does not wait on the save to the portfolio analytics platform.